**Q: If a client cancels an MCP task, is my server obligated to kill the job? Some of our deployments can't be stopped halfway.**

It isn't obligated. Cancellation in the MCP Tasks extension is cooperative. When a `tasks/cancel` request arrives, which a client can send at any time, your server acknowledges it with an empty result and honors it when possible.

The acknowledgment recognizes the client's intent without promising that the work stops. A task may still reach a terminal status other than `cancelled`, so a deployment that runs to the end can finish as `completed`, or as `failed` if a JSON-RPC error occurs. Client authors should therefore treat the empty result as receipt of the request and check the task's final status, for example with `tasks/get`.